**Q: We run Claude Code through Bedrock. I sign in with `aws login`. Will those credentials work?**

Yes, as of Claude Code 2.0.64. That release, dated December 10, 2025, added Bedrock support for AWS Management Console credentials obtained with this command:

```bash
aws login
```

Because support was added in 2.0.64, confirm that your installation is at least that new by running `claude --version`. Bedrock users got a second change in the same release: Claude Code 2.0.64 also improved the efficiency of token counting on Bedrock.